# Review Notes on a Claude API Cost Proposal

A teammate submitted this plan for a service that calls the Claude API:

> One key serves our chat feature and our nightly job. I divided total spend by all tasks to get one cost per task. I propose enabling prompt caching and lowering effort on both paths. Our eval covers chat. I read some nightly outputs myself and they looked fine.

**The blended figure should be split.** Chat is an interactive path and the nightly job is a separate traffic class, even though they share a key. Profile them, rank levers for them and validate changes on them separately. The combined cost per task describes neither workload.

**The chat eval says nothing about the nightly job.** An eval validates the traffic class it covers and no other. It can test the effort change on chat. On the nightly path that change should be marked "needs an eval before applying".

**Reading outputs does not fill the gap.** Effort is a tradeoff lever, one that exchanges cost for intelligence, as model choice does. Manual review can gate a free win, a change that lowers cost without lowering quality, but it never clears a tradeoff. The read-through is therefore usable as a gate for prompt caching and not for effort.

**The underlying concern is the quality bar.** That bar is the eval, test suite or outcome checks applied to the LLM calls. Where it is absent, a smaller bill cannot be told apart from a regression. The next question for the author is what outcome check the nightly job can provide.